**Worked example: explaining a gap of 30 in one day's refusal logs**

An agent built on the Claude Messages API logs two events: each classifier refusal (a response with `stop_reason` equal to `refusal`) and each response served by a fallback model, the second model that retries a refused request. This is the recommended monitoring, since refusals return HTTP 200 and never enter an error rate. The alert belongs on the gap between the two counts. The numbers below are illustrative.

| Caller | Refusals | Served by fallback |
| --- | --- | --- |
| Main loop | 80 | 80 |
| Search subagent | 18 | 0 |
| Model call inside a tool | 7 | 0 |
| Structured-output extractor | 15 | 10 |
| Total | 120 | 90 |

**Step 1: split the gap by caller.** The shortfall of 30 is 18 + 7 + 5.

**Step 2: explain the zeros.** Only the main loop and the extractor had fallback configured. A subagent is a separate request path, and so is a model call made from inside a tool. Each one needs fallback of its own, and adding it addresses 25 of the 30.

**Step 3: examine the remainder.** The extractor sends a schema. Requests that use structured outputs or strict tool use can be refused with no fallback attempt, which makes the schema the first thing to check for those five.

**Step 4: note what the table can't show.** Replies that decline in ordinary text don't trigger fallback, so a closed gap doesn't prove that every user got an answer.

**Step 5: count the load.** All 120 refused requests consumed rate limit, including any that weren't billed.